**Q: I spend all day approving Claude's edits and can only juggle a couple of tasks. What's the path out of that?**

Anthropic's article "The path to an AI-native SDLC" names this as a common Build-stage problem and suggests three maturity levels. Reviewing each edit and command is part of Crawl, where you also agree the approach with Claude before any code is written, including which files will change and which tests to run. Walk has Claude build from spec.md, the requirements and design spec, in auto mode, using shared skills, hooks and a well-maintained CLAUDE.md. At Run, engineers operate several sessions at once. Each session has its own environment, works within the limits you set, and has a clear definition of done.